**Our Claude flow reads a chart image and writes out a revised one. I was planning to put both file paths in the prompt text so reviewers can find them. Good enough for the claude-api skill's eval report?**

There is a dedicated place for them. When the evaluated flow involves images, screenshots or generated files, save each one as a sidecar file, meaning a separate file rather than content embedded in the JSON. Then reference it through the structured `attachments` slot, which is what lets the report show it inline.

Direction decides where the reference lives. Inputs, like your original chart, go on the case's row in `results.jsonl`. Outputs, like the revised chart, go on the turn in the trace file `traces/<id>_rep<k>.json`.